**How many AI agents does etoro run, and how does a regulated firm come to trust them?**

etoro put more than 20 of its own agents, built on Claude Code, to work across architecture, IT operations, DevOps, banking, finance, and marketing. Each agent has its own identity, its own memory, and a sealed environment. Anthropic's case study credits that separation with letting a regulated company trust them. CEO Yoni Assia gave an example using two of the agents: "The neo-banking agent and the marketing agent can't touch each other's world, by architecture, not by promise." Neo-banking is one of the services etoro offers customers, alongside trading, investing, and wealth management.